**`forceLoginOrgUUID`: string or array**

The Claude Code setting `forceLoginOrgUUID` accepts a string with one UUID for a single Anthropic organization, or an array of strings for several. It is unset by default, which lets any organization log in. A single UUID, from any settings file, also pre-selects that organization during a claude.ai or Claude Console login. This `managed-settings.json` example accepts logins from either of two organizations and pre-selects neither:

```json
{
  "forceLoginOrgUUID": ["xxxxxxxx-xxxx-xxxx-xxxx-xxxxxxxxxxxx", "yyyyyyyy-yyyy-yyyy-yyyy-yyyyyyyyyyyy"]
}
```